Order matters when you roll out end-customer attribution on an Anthropic-hosted deployment of Claude in Microsoft Foundry. First the organization holding your Foundry resource must be linked to the Claude API organization where the user profiles were created, and only then should requests include profile IDs. Reverse the order and a request carrying an ID from that Claude API organization fails with a `400`. With the link established, each request names its user profile in the `anthropic-user-profile-id` header.